`/skill-doctor` is the command that the CONTRIBUTING-skills.md template in Anthropic's single-agent-loop-kit repository names for showing skill usage:

```
/skill-doctor
```

The template mentions it alongside one of its rules for retiring skills from an agent shared by many teams: any skill that nobody has loaded in a quarter gets deleted. The usage that the command shows is how those unloaded skills can be identified.